**Is there a UI for `trustBootstrapDelivery`, or do I have to hand-edit it?**

There is a menu for it. In Claude Desktop 20.10192.0 or later, the in-app configuration window shows the key as **Trust bootstrap-delivered settings**, with three options: **Not set**, **Trust**, and **Ask each user**.

The key controls whether users must approve sensitive values from your bootstrap server, the endpoint that returns each user's configuration. When it's unset, the default depends on how `bootstrapUrl` arrived: machine-scoped device management means no prompt, and a local file or user-scope registry policy means the consent dialog appears. If device management sets `bootstrapUrl` and you still want the prompt, choose **Ask each user** and export the profile.